The `build-agent` skill in Anthropic's Small Business plugin, which turns an owner's repeated task into a reusable skill, comes with three reference files. `reference/capture.md` covers getting a complete picture of the task without an interrogation. `reference/skill_authoring.md` covers the structure, the frontmatter and where approval gates belong. `reference/gotchas.md` covers the failure modes that produce a skill nobody uses.